A backend engineer at a property-management firm wants details about a lease file stored with the Claude API. His first attempt puts the file's name, `document.pdf`, at the end of the URL, because that is how he thinks of the file.

Get File Metadata, an endpoint in the Claude API's beta files group, identifies a file by its ID. The route is `GET /v1/files/{file_id}`, and it has a single path parameter, `file_id`. A path parameter is a value written into the URL itself, and this one is a string holding the ID of the File. An ID looks like `file_011CNha8iCJcU1wXNR6q4V8w`, so he puts the ID where the name was:

```bash
curl https://api.anthropic.com/v1/files/$FILE_ID \
    -H 'anthropic-version: 2026-10-21' \
    -H "Authorization: Bearer $ANTHROPIC_API_KEY"
```

With `FILE_ID` set to that ID, the filename arrives as a field of the response.